**Q: I'm new to this. My plugin is a folder with a bunch of subfolders. Do I upload the files one by one, or can I zip everything?**

Either works with Create Plugin (`POST /v1/organizations/plugins`) in the Claude Plugins API, which is available to Claude Enterprise organizations. The request is `multipart/form-data`, and you have two options:

1. Send one part per file, and set each part's filename to the file's path within the Plugin, for example `skills/review-pr/SKILL.md`. The filename is how the folder location is conveyed.
2. Send a single `.zip` or `.plugin` archive that holds all the files.

Whichever you choose, the parts are named `files[]`, and the files must include the manifest at `.claude-plugin/plugin.json`. The manifest is where the Plugin gets its `name`, `display_name`, `description` and `manifest_version`.